Fine-tuning on the Claude API is not an option at present: the API does not currently offer it. Fine-tuning here means taking a pretrained language model and training it further with additional data. The route for anyone interested in exploring it is to ask their Anthropic contact. Claude itself has already been fine-tuned to be a helpful assistant.